**Q: The Claude app is installed in Slack. The person setting up Claude Tag is asking me for "the code." Where do I get it?**

Post this in a channel, with no other text:

```
@Claude connect
```

Alternatively, send this word alone in a direct message with Claude:

```
connect
```

Claude returns a code that pairs your Slack workspace with their Claude organization. Pass it to the person who asked you to install, and do it promptly, since it expires after 15 minutes. If you use a channel, choose one that belongs only to your workspace, because Claude can decline to reply in guest and shared channels.